**A test that passes on one backend only**

A used-car marketplace parses listings into JSON with Claude Opus 5.6 and can route calls to either the Claude API or Vertex AI. A developer writes one shared rule: if schema compilation time runs out, expect HTTP 429. A reviewer flags it as wrong for half the deployment.

The reviewer is right. On Claude Opus 5.6 and Claude Sonnet 5.6, an organization has a share of time for compiling JSON output schemas, the definitions that fix the shape of a reply. The status for using it up depends on the platform:

| Platform | Status |
| --- | --- |
| Claude API | 429 (error code `schema_compilation_rate_limit_exceeded`) |
| Amazon Bedrock | 529 |
| Vertex AI | 529 |

The rule therefore needs a branch per platform. The response is to retry later or send fewer different schemas. On Bedrock and Vertex AI the limit is more likely even with a single schema, which calls for slower sending.